**Q: Can I message a coworker from inside a Claude chat with Jetpost?**

Yes. Jetpost, a shared-inbox plugin in the Claude marketplace, lists team messaging as a feature. According to its listing, you can send a note, an update or a summary without leaving the chat, and you can address it to a single teammate or to the whole team. The message lands in each recipient's Jetpost inbox, and they get notified. One of the prompts that the listing suggests trying in Claude is "Send this plan to my team on Jetpost."